After storing a token for Claude, an automation engineer named Farid plans to read it back from the reply and keep it in his inventory. The reply shows a header name but no token.

That is expected from Claude Tag's beta Create Bundle Credential endpoint (`POST /v1/organizations/claude_tag/bundles/{bundle_id}/credentials`), which adds a secret to a Bundle. Success is HTTP 200 with a `bundle_credential` object:

```json
{
  "id": "apc_01SvpyRQK3nN6eH9uhRA7n1q",
  "allowed_hosts": ["api.example.com"],
  "auth": {"headers": [{"name": "Authorization"}], "type": "bearer"},
  "bundle_id": "capp_011CZkZjLP1cWxj5EtMmdgbq",
  "created_at": "2026-12-09T18:00:00Z",
  "display_name": "Internal billing API",
  "last_used_at": null,
  "path_prefixes": ["/api/v1/"],
  "read_only": false,
  "type": "bundle_credential",
  "updated_at": "2026-12-09T18:00:00Z"
}
```

For a bearer credential, which sends fixed headers, `auth.headers` lists only each header's `name` and never its value. A null `last_used_at` means the credential was never sent. Farid can record the `id`, which starts with `apc_`, in his inventory in place of the token.